Six tables in a logistics company's warehouse all claim to hold shipment counts, and the data engineer who inherited them wonders which to keep before connecting an AI agent.

In the June 3, 2026 article "How Anthropic enables self-service data analytics with Claude," Anthropic's data team recommends fewer, more heavily governed logical models. The approach addresses concept-to-entity ambiguity, where an agent cannot choose the right fields for a question. The engineer would curate a small set of canonical, single source-of-truth datasets that are clearly owned, consumption-ready and discoverable, then aggressively deprecate the near-duplicates.

Speed-oriented tables do not have to disappear. The team says physical rollups and caches still matter for cost and performance, but they should derive mechanically from the canonical models rather than living alongside them as alternatives.